**Q: Once I've resent a refused prompt to a different Claude model myself, should the next turn go back to the original model?**

In the client-side retry pattern on Claude Platform, the conversation stays with the second model. The pattern has three steps, all handled by your application. First, your code detects that the Claude API request was refused. Second, it sends that request to a second model. Third, it keeps the conversation on that second model for the turns that follow. Anthropic's worked example of this approach is titled "Retrying a refused request on another model." It differs from server-side fallback, where the switch between models happens on the server; here the detection and the resend both live in your own code.